**Preflight checklist: five gates at baseline for a Claude API eval hillclimb**

A hillclimb improves a prompt or configuration over successive eval rounds. With the baseline results for your Claude API application in hand, clear these gates before round 1.

- [ ] **Headline rebuilt by hand.** Load the per-case `grade` values and calculate the number you plan to report. Do not accept an aggregate field on trust. A sum read as a mean, or a per-rep figure read as per-case, can look like a breakthrough that never happened.

- [ ] **Noise floor computed.** On the target metric, find the paired-difference 95% confidence interval at the present n × R (cases multiplied by reps) and take its half-width. Use the rep count that the baseline run really had.

- [ ] **Noise floor compared.** Write it beside the headroom, which is ceiling minus baseline, and beside the smallest gain you would ship on. The gate fails when the noise floor is bigger than either figure, since the eval then cannot resolve the decision.

- [ ] **Train and test agree.** If the cases are split, the two baseline means should match within noise. When they don't, draw the split again before round 1 begins. A random split does not blunt the analyzer (the step that studies results to guide changes), which remains free to concentrate on the failures inside train.

- [ ] **Mechanism responds.** Identify what the score should depend on, such as a tool, a memory store or an instruction file. With it disabled, the score should drop. With it enabled, the transcripts should show it engaging. If neither setting moves the score much, the eval measures something other than the lever you plan to pull.